**Q: In `acceptEdits` mode Claude Code still asks before running Bash commands, so letting it edit freely in IntelliJ IDEA can't lead to anything being executed, right?**

That assumption isn't safe in a JetBrains IDE. `acceptEdits` is the permission mode that approves most edits inside your working directory without asking, except in protected paths. When Claude Code runs in a JetBrains IDE in that mode, it may be able to modify IDE configuration files that the IDE can execute automatically. An edit could therefore result in something being run, which may allow bypassing Claude Code's permission prompts for Bash execution and may raise the risk of using `acceptEdits`. Consider Manual mode for edits when you work in a JetBrains IDE.